**Q: We're adding a "chat with this worker" box to our ops console, so an operator can type a hint to any thread in a Claude Managed Agents session. Will that work for threads started by a dynamic workflow run?**

The viewing half will work and the typing half won't. In Claude Managed Agents (beta), the server creates session threads for a workflow run as its workflow needs them. Their `type` is the ordinary `session_thread`, and your console can list, read and stream each one like any child thread. You can't send input to a run's thread, and you can't interrupt it by its thread ID. Make those panels read-only. If an operator needs the work halted, ask the agent to stop the run, which is how a run's threads get stopped.